# Questions about Go module failures under `limited` networking

These answers cover cloud sandboxes in Claude Managed Agents (beta) whose environment uses `limited` networking, the mode that restricts outbound traffic to `allowed_hosts` plus any access you switch on.

**I added `goproxy.io` to `allowed_hosts`. Why are some requests still not accepted?**
Go's module services and sites, including `proxy.golang.org`, `goproxy.io` and `go.dev`, take only some `GET` and `HEAD` requests from a `limited` sandbox. Listing them does not lift the restriction.

**Why does one module download cleanly while another fails?**
The module's host makes the difference. `proxy.golang.org` and `sum.golang.org` give full service to most modules on well-known public hosts such as `github.com`, `golang.org` or `k8s.io`. Anthropic maintains the list of those module hosts, and nothing in `allowed_hosts` edits it.

**What happens to the remaining modules?**
For them the proxy supplies only versions already in its cache, and `sum.golang.org` responds with a 404 error. Go then cannot write the module into `go.sum`. A dependency can trigger this even if the module you asked for is fully served. Versions that `go.sum` already contains are not looked up.

**The proxy has my version cached, and only the checksum step fails. What is the fix?**
Have the agent run the following, with the module's host in place of the example:

```bash
go env -w GONOSUMDB=go.example.com
```

In this case you skip the two steps otherwise needed for a module from another host, which are adding the host to `allowed_hosts` and setting `GOPRIVATE`. `GONOSUMDB` stops checksum verification against `sum.golang.org`, so use it for trusted hosts only. Should you end up setting both, `GONOSUMDB` must also name every host in `GOPRIVATE`.